Marcus manages a property rental office and uses a Claude plugin that writes tenant notices. The notices come out more formal than he likes, and every time he pastes the result into a new message and asks for a friendlier version.

He could change the plugin itself, with Claude's help. In claude.ai or the desktop app, he opens the plugin from his plugins list, opens its menu, and selects **Edit with Claude** if the menu offers it. Claude opens a conversation that starts with a prompt about changing that plugin, and he can describe the tone he wants there.

The option isn't present on every plugin. In particular, **Edit with Claude** doesn't appear for plugins that come from his organization's own marketplaces.